**Manage plugins and the other ways to turn off a colors mod**

**Manage plugins** in the Claude Desktop app disables or uninstalls the plugin of a Claude Code mod that you installed, such as one that colors the Code tab. If **Manage plugins** isn't shown and you have the CLI, you can disable or uninstall a marketplace plugin from your shell. Other mods are turned off by moving a directory. A mod that Claude wrote goes out of the mods folder of the session where Claude wrote it. A mod that you placed under `~/.claude/skills/`, such as `~/.claude/skills/paper/`, goes somewhere outside `~/.claude/skills/`.